A coffee roastery's inventory tool sends Claude a raw schema sprinkled with `example` values and a `decimal_places` setting on the price. Everything ran until someone added `example` to the whole batch object, and then the Claude API returned a 400 error.

Structured outputs, which make Claude follow a JSON Schema, treat a small group of nonstandard keywords by position. The group is `example` and Pydantic's `ge`, `gt`, `le`, `lt`, `multiple_of`, `max_digits`, and `decimal_places`. They return a 400 error only on an object or next to `anyOf` or `$ref`. Anywhere else, the API accepts them and doesn't enforce them.

```json
"price": { "type": "number", "decimal_places": 2, "example": 14.5 }
```

This field passes, but nothing limits the price to two decimals. The developer removes `example` from the batch object and checks decimal places in application code. Some rules differ on Claude 5.5 and earlier models.